**Q: Six of us are going away together. I figured I'd set up an AUTONOMAD group trip in Claude so we can all vote and split the cost. That works, doesn't it?**

It doesn't work from Claude. AUTONOMAD does offer group trips, in which everyone votes and each person pays only their own share, but its Claude marketplace listing says the feature is only on the AUTONOMAD website and its iOS and Android apps. For the six of you to vote and pay separately, set the trip up in one of those places. What the listing describes for Claude is one link that books the chosen flights, hotels and tours with a single payment.